**Questions and answers for a new Claude Code champion**

**Why did my administrator message me about being a champion?**
Anthropic's Claude Code communications kit advises administrators to recruit champions after launch by sending a DM to the two or three most active people in the `#claude-code` channel. An invitation like this reflects your activity there.

**How much work is it?**
The kit's draft DM calls the role low lift. You mostly keep posting what you already post. The draft also offers first crack at new features, a direct line to the Anthropic team and a short playbook. Administrators are told to rewrite the kit's copy in their own voice, so your invitation may be worded differently.

**A colleague wants to put all our project documentation into `CLAUDE.md`. What should I say?**
`CLAUDE.md` is the file Claude Code writes when someone runs `/init` in a repository. It captures build commands, architecture and conventions, and later sessions in that repo start from it. Advise your colleague to hold it to less than two screens, because it is a cheat sheet, not documentation.

**Someone keeps correcting Claude about our deploy branch. Is there a tip for that?**
Yes. Have them prefix the correction with "remember that…", for example "remember that we deploy from the release branch, not main." Claude Code saves the fact to auto memory and starts every future session knowing it, so the same correction isn't needed next week. The prefix works whenever Claude misses something it should have known about the project.